Repeated verification prompts from Microsoft, or being returned to the sign-in step while connecting a work or school account to Claude's Microsoft 365 connector, point to a possible block on the connection. The person to ask about it is the Microsoft Entra admin, because the cause may be a Conditional Access policy.